Claude Agent, the coding agent that JetBrains built on Anthropic's Claude Agent SDK, is included in the JetBrains AI subscription at no extra cost. The same subscription covers Junie, JetBrains' first-party coding agent. Because both come under one unified subscription, developers have flexibility in deciding which agent to use in their work.